**Get artifact metadata (Claude API, compliance endpoints)**

Get artifact metadata is a compliance endpoint of the Claude API, called as:

```
GET /v1/compliance/apps/artifacts/{artifact_version_id}
```

It returns descriptive information about a single artifact version, such as its title, type, size, MD5 hash, creation time and the chat it belongs to. The content body of the artifact is left out of the response. The version to describe is chosen by the `artifact_version_id` value placed in the path.